A newsroom's tooling developer built a service that downloads articles and strips them to clean text. Reporters keep pasting its output into chats by hand, and she wants every page Claude reads to come through it. Claude Desktop on third-party (3P) can route Web Fetch, its built-in tool for retrieving a URL, through her own MCP server.

She adds `replacesBuiltinTools` to that server's entry in `managedMcpServers`, remote or local, using the fetch tool's name as the server lists it:

```json
"replacesBuiltinTools": { "WebFetch": "fetch_page" }
```

Her tool gets the page's `https` address in an argument named `url` and returns the page as text. Older Claude Desktop versions either ignore the key or turn Web Fetch off, so she also adds `"WebFetch"` to `disabledBuiltinTools`, which removes direct fetching where the key is ignored.